**The `pdf` Agent Skill in a complete Python call**

`pdf` is Anthropic's pre-built Agent Skill for generating PDF documents. A full Claude Messages API request that uses it names a model supporting code execution, lists the Skill in `container.skills`, states the task and enables the required code execution tool. With `client` as a configured Python SDK client:

```python
response = client.messages.create(
    model="claude-opus-5-6",
    max_tokens=16000,
    container={
        "skills": [{"type": "anthropic", "skill_id": "pdf", "version": "latest"}]
    },
    messages=[{"role": "user", "content": "Generate a PDF invoice template"}],
    tools=[{"type": "code_execution_20260521", "name": "code_execution"}],
)
```